The `/onboarding` skill in Anthropic's HR plugin (`human-resources`, in the GitHub repository anthropics/knowledge-work-plugins) gives Claude extra instructions when an HRIS (human resources information system) connector is connected, which the skill marks with the placeholder `~~HRIS`. In that case Claude is told to pull the new hire's details and the team org chart, and to auto-populate the tools access list based on the role. These steps apply only when that connector is available.